Before adopting a cheap-first, retry-on-failure policy for an auction-house catalog system, its developer worries that the supporting evidence came from problems available online. The worry has a basis: SWE-bench Pro is public, and Claude models can reproduce parts of its tasks from training.

Anthropic tested for this. A model judge flagged problems with strong signs of recall, and Anthropic recounted its comparisons of prompt caching, model choice, effort (the cost-for-intelligence setting), upgrades and re-run policies without them. No comparison reversed and no tie broke. Score gaps shifted by less than 2 points, and cost ratios by at most 11% of their value.

One gap remains: models might have seen the unflagged problems too, so an effect of recall is still possible. The developer can take the direction of each result as a starting hypothesis and measure the policy on tickets from the catalog system.